**What decides whether `setup init` makes a brand-new MCP tunnel or connects to one we have? I don't see a create/attach switch.**

The presence of a tunnel ID decides it. In MCP tunnels on Claude Platform (research preview), tunnel IDs look like `tnl_...`. Supply one through `--tunnel-id` or the `TUNNEL_ID` environment variable, and `setup init` attaches to that tunnel:

```bash
docker compose run --rm setup init --tunnel-id tnl_...
```

Leave it out and the command creates a new tunnel, since the flag has no default value. One exception applies to repeat runs: when the output destination already holds a tunnel ID, `setup init` reuses that ID instead of creating another tunnel.